**Need room for another CA on a Claude Enterprise MCP tunnel, but nothing listed is unused. Options?**

Revoke nothing. When each non-revoked certificate authority (CA) under **Certificates** is on your list of CAs in use, revoking any of them makes requests fail immediately on installs that still use it.

To make room, remove a cluster or host whose CA no other install shares. An added Docker Compose host uses its first host's CA, so that CA is shared. If no cluster or host fits, or if the tunnel has only one install, contact your Anthropic account team. Research preview tunnels, marked by a **Beta** badge, a **Beta token** or a missing **Connect tokens** section, follow this guidance only on release 3.0.0 or later.